Before demo day, Ingrid wants proof that the refresh button in her library's opening-hours widget really reaches the server. Until now she has only read the code and hoped.

Her widget is an MCP App, an interactive UI that a Model Context Protocol server provides as a resource, and basic-host lets her exercise it. This test host ships in the `modelcontextprotocol/ext-apps` repository. She starts it from `ext-apps/examples/basic-host/`, pointed at her server (macOS/Linux form):

```bash
SERVERS='["http://localhost:3001/mcp"]' npm start
```

At `http://localhost:8080` she finds a simple interface where she selects a tool and calls it. When the tool is called, the host fetches the UI resource and renders it in a sandboxed iframe. Inside that frame Ingrid can interact with the app, press the refresh button, and verify that tool calls work correctly.